**I get tired of re-explaining my job to an AI every time. How does Betty Woods at Miro avoid that in Claude Cowork?**

She keeps the context in a Cowork project that she calls the main holder of "who Betty is." Woods, Scaled Success Lead for Global Programs at Miro, loaded it with her team's strategy, how the work connects to specific OKRs, and her communication styles for Slack, email and LinkedIn. She said she uses Claude Cowork as a thought partner about 80% of the time, typically giving it a brain dump of a problem and her thinking, then asking what it recommends. Because of that stored context, she said, the output is usable right away, and she mainly spends time refining when crafting specific messages.